List projects, Get project details, List project attachments, and Get project document content are the Compliance API endpoints that expose claude.ai projects to Claude Enterprise organizations. A project bundles related chats together with custom instructions, knowledge base content, and attached files or text documents. These endpoints also return projects in the new projects experience, in which Claude runs the work in remote sessions. Calls need a Compliance Access Key with the `read:compliance_user_data` scope; an Admin API key returns 403 Forbidden.